**New to this: what are the steps for linking our Google Cloud project to our Anthropic organization, and why does an admin have to be involved?**

Linking a cloud account for Claude Platform starts in the Verification Portal, the place where organizations request Anthropic's programs. You enter the ID of the account there, which in your case is the Google Cloud project. An admin of that project then runs a short setup in your cloud. The portal checks the result, and you finish with an account that shows as Linked.

The admin's involvement is the proof of ownership. Nobody can run the setup unless they administer the account, so a completed link tells Anthropic that the account belongs to you. AWS accounts and Azure subscriptions follow the same pattern.